**What comes back from Zoom after a user authorizes**

Two values arrive at an app's callback URL once a user has authorized it on Zoom: the authorization code and the `state` value, unchanged from what the app originally sent. Both travel in the query string, in the form `/callback?code=...&state=...`. Before trading the code for a token, the app pulls its own copy of the state from the user's session and confirms that the two are equal, for example `"abc123" === "abc123"`. These steps close the state parameter flow laid out in the Zoom plugin for Claude, in anthropics/knowledge-work-plugins.